**The four pre-built Agent Skills**

Anthropic offers four pre-built Agent Skills in the Claude API. A Skill extends Claude with specialized expertise for a task, and each has a short identifier.

| Skill | Identifier | What it does |
|---|---|---|
| PowerPoint | `pptx` | Creates and edits presentations |
| Excel | `xlsx` | Creates and analyzes spreadsheets |
| Word | `docx` | Creates and edits documents |
| PDF | `pdf` | Generates PDF documents |

PowerPoint and Word cover creation and editing, Excel covers creation and analysis, and PDF covers generation.